To fill the wait in a home renovation estimator, a developer rotates canned lines such as "Measuring your kitchen" and "Pricing tile." The lines have nothing to do with what Claude is doing, and users notice when a bathroom project shows kitchen messages. The app calls Claude Opus 5.6 through the Claude API.

Reasoning summaries (`display: "summarized"`) can't replace the canned lines here. On Claude Opus 5.6 and Claude Sonnet 5.6, a summary shows up only after the reasoning in its block is over, and no request setting makes it come sooner.

Thinking titles are the way to show what Claude is working on during the wait. The developer requests them in place of summaries by setting `display` to `"titles"`. In the stream, each `thinking_delta` event that has text carries one title, so the app can update its status line from those events and skip the empty ones.